**Q: Default retry settings for the Linux Zoom meeting bot in the Zoom plugin for Claude?**

There are four tunable parameters in the Linux Meeting SDK bot guide, which ships with the partner-built Zoom plugin in Anthropic's `anthropics/knowledge-work-plugins` repository. Two cover joining a meeting: `join_retry_attempts` defaults to 5, and `join_retry_interval_ms` defaults to 60000, or one minute. The other two cover reconnecting after a mid-meeting network failure: `reconnect_max_attempts` defaults to 3, and `reconnect_base_delay_ms` defaults to 2000, or two seconds. In the guide's C++ `BotConfig` struct they appear as:

```cpp
int join_retry_attempts = 5;
int join_retry_interval_ms = 60000;
int reconnect_max_attempts = 3;
int reconnect_base_delay_ms = 2000;
```